**On-call runbook: Files API alerts**

Use this when calls to the Claude Files API (`/v1/files`), or Messages requests that reference a `file_id`, begin to fail. Start from the HTTP status.

**413.** One file is above the 500 MB maximum. Send a smaller file.

**404.** The body looks like this:

```json
{
  "type": "error",
  "error": {
    "type": "not_found_error",
    "message": "File `file_011CNha8iCJcU1wXNR6q4V8w` not found."
  },
  "request_id": "req_011CQFYcrRp7mCHLDsAYT8Qt"
}
```

Don't conclude that the file is gone. The same error is returned when the ID doesn't exist and when the caller lacks access to the file. Files belong to the workspace they were uploaded in, so check the key's workspace access as well as the ID. Record the `request_id` in the incident log.

**400.** Several causes share this status. Narrow it by what the request was doing:

- *Uploading, and other uploads fail too:* the organization may have reached its 1 TB storage limit.
- *Uploading one particular file:* inspect the name. It must be 1–255 characters long and free of `<`, `>`, `:`, `"`, `|`, `?`, `*`, `\`, `/` and Unicode characters 0–31.
- *Downloading:* read the file's metadata. Uploaded files show `"downloadable": false`; only files created by skills or the code execution tool can be fetched.
- *Calling `/v1/messages`:* the file may be larger than the context window, as a 500 MB plain text file would be.

**Traffic spike.** File-related calls are limited to approximately 500 requests per minute. Slow the offending job, and if the volume is permanent, write to sales@anthropic.com to request a higher limit.